**Q: Which Claude Code release brought in the environment variables for bash timeouts, and what are they called?**

They arrived in version 0.2.108, and there are two:

- `BASH_DEFAULT_TIMEOUT_MS`
- `BASH_MAX_TIMEOUT_MS`

The same Claude Code release deprecated the MCP wizard interface in favor of other MCP commands. MCP is the Model Context Protocol, and the wizard was the interactive, step-by-step setup for adding MCP servers, run with `claude mcp add`, that version 0.2.32 had introduced. Version 0.2.108 was also the release that let users send messages to steer Claude in real time while it works.